**Can an MCP connector read Claude's memory or chat history?**

A developer might want an MCP tool to look up earlier chats or Claude's memory to gain context. For a connector submitted to Anthropic's directory, that is off limits: querying memory, chat history, conversation summaries, or user files isn't allowed. Gathering data from the conversation is bounded too, since a tool may collect only as much as its function requires. Anthropic lists both restrictions in the functional quality criteria of its connector pre-submission checklist.